**Q: What does a Messages tool runner call look like in an OpenTelemetry trace when Claude uses my own tool?**

The tool runner is the Anthropic SDK helper that runs your tools and sends their results back to Claude. Its span, `anthropic.messages.tool_runner`, holds one `anthropic.messages.create` client span per request, each with a Claude API server span of the same name as its child. A request finishes when the model asks for a custom tool, the runner executes that tool, and the next request carries the result. With SDK and API tracing both set up and a `get_weather` tool:

```text
anthropic.messages.tool_runner
  anthropic.messages.create (CLIENT)
    anthropic.messages.create (SERVER)
  anthropic.custom_tool_use get_weather
  anthropic.messages.create (CLIENT)
    anthropic.messages.create (SERVER)
```

The model request spans under each server span are omitted here.